Alternative investments are frequently held below the household level, in an IRA, a trust, one person's name or a single named account. A request about "Robert Harrington" or "the Northgate account" therefore refers to that entity alone. For this reason Anthropic's Claude for Financial Advisors plugin instructs Claude, in its alts-brief skill, to keep to exactly the level the advisor gave, without quietly expanding an account into its household or shrinking a household to one account. The skill calls this level the "identity grain".